**Project plan: a conference organizer's assistant on Claude Opus 5**

*Purpose.* Organizers load speaker submissions, venue quotes and last year's schedule. The assistant returns a planning workbook and a sponsor deck, then answers follow-up questions in chat.

*Inputs.* Claude Opus 5 has a 1M token context window, and that figure is the default as well as the maximum. Its reasoning, tool calling and instruction following remain consistent throughout the window, so a scheduling rule stated early still applies alongside material loaded much later.

*Outputs.* Rooms, sessions and costs each get a sheet, linked by formulas. Complex multisheet spreadsheets with non-trivial formulas and well-structured slide decks are both within Claude Opus 5's abilities. The sponsor deck must match the conference template, so the prompt supplies that template along with the style rules.

*Subagents.* A subagent is a helper agent that takes on part of the work. Claude Opus 5 coordinates teams of them well: writer-verifier patterns, in which one agent drafts and another checks, are effective, and agents seldom overwrite each other's work. Our volunteer-run event is cost-sensitive, so the plan caps delegation.

*Chat replies.* The rules and template make the system prompt long, so conciseness is requested twice. The main instruction reads:

```text
Keep responses focused, brief, and concise. Keep disclaimers and caveats short, and spend most of the response on the main answer. When asked to explain something, give a high-level summary unless an in-depth explanation is specifically requested.
```

A brief reminder sits close to the end of the system prompt:

```text
<tone_preference>
Keep outputs reasonably concise.
</tone_preference>
```